# Who is charged in the report: attribution in Claude Tag threads

Claude Tag, Claude's presence in Slack, often works in channels where many people take part. When an organization on a Claude Enterprise plan groups the Usage and Cost Analytics API's beta cost endpoint by `claude_tag_user_id`, it gets a row for each Slack user Claude did work for. Attribution is the set of rules that decides which row receives a given piece of channel spend. At any one time, spend goes to at most one Slack user.

Requested work is the simpler case. The spend for a reply belongs to the member whose message Claude was answering. A thread is therefore not assigned as a whole to one person. If three colleagues each address Claude in the same thread, the spend is divided among the three, reply by reply.

Claude also picks up work without being asked. That spend goes to someone in the thread where the work happened, chosen in this order:

1. The member whose message Claude acted on, when such a member exists.
2. Failing that, whoever mentioned Claude into the thread.
3. If nobody mentioned Claude, the person who started the thread.

When the thread was started by Claude, another app or a bot and no person can be attributed, the spend lands in a row whose user ID is null.

Attribution is a reporting view and leaves billing as it was. A member whose ID appears on a row of channel spend is not billed through their seat for it. Channel work continues to bill to the organization's usage balance.